A lecturer teaching a course on financial software wants a short example of why two banks cannot simply share the same rules for spotting unusual payments.

Anthropic's case study on Parcha, a vendor of AI compliance tools, offers one from transaction monitoring. Every bank needs to monitor transactions, but the criteria vary wildly. One institution flags transactions over $10,000 to certain countries, while another monitors velocity patterns, meaning how quickly transactions occur, or merchant categories.

The example also shows what the variation costs a vendor. At Parcha, each variation previously required custom code. According to the case study, Parcha's system powered by the Claude Agent SDK now adapts to these requirements "through configuration, not reconstruction." The lecturer can set the two institutions side by side and ask students how one system serves both without being rebuilt.